**Our users ask both broad conceptual questions and very specific lookups by ID. Do I have to choose between embeddings and keyword search?**

You don't need to choose, because the two methods have complementary strengths. Semantic search, built on embeddings, understands context and meaning, which serves the conceptual questions. Lexical search, classic text matching with an algorithm such as BM25, makes sure that exact term matches aren't missed, which serves lookups like "INC-2023-Q4-011". Anthropic's Claude Academy course "Building with the Claude API" combines them in a RAG pipeline by running both in parallel and merging the results. The combined system is more robust and handles both kinds of query effectively.